The `tools` parameter of Claude's Messages API, which provides the tools for a request, stopped being mandatory in one situation on February 27, 2025. Before that date, a request containing `tool_use` and `tool_result` blocks had to provide tools. After the change, a request could include those blocks without supplying any `tools`.